**Need case studies and references. Which Kowalah skill?**

Use `customer-advocacy`. This skill in the Kowalah plugin, which is listed in the Claude marketplace, is for teams that need case studies, references and reviews, and its description raises the question "Who's asking customers?" It helps run, improve or set up the steps involved: how the team finds happy customers, asks them at the right moment, gets their approval and produces the story. Those three verbs mean it applies to a process that already exists as well as to one being built.